**Observing fluency, fabrication and variation in AI output**

Three short experiments let a domain expert watch generative AI behave in different ways. Requesting an explanation of a popular concept shows fluent, largely accurate output. Asking for five verifiable details, then counting how many are fully correct, tests precision. Sending that identical request in a new conversation reveals what sampling changes. As an optional extra, the five-detail request is repeated and re-scored where citations are enabled, such as Claude's Research mode. Together these steps make up the Verification Test in Claude Academy's lesson on Next Token Prediction.